All five effort levels (`low`, `medium`, `high`, `xhigh`, `max`) work on Claude Opus 5, where effort sets how many tokens a Claude API response spends. Start at the default, `high`. Demanding coding and agentic work justifies `xhigh`, and `max` suits a task that merits unconstrained token spending. Use `low` and `medium` liberally wherever evals show quality holds, since they are the primary control for token cost and response time. Values inherited from an earlier model should be replaced by a fresh effort sweep, meaning a test of the levels on your evals.